`claude-fable-5-2`, `claude-fable-5-1` and `claude-fable-5` are the aliases that select Claude Fable 5.2, Claude Fable 5.1 and Claude Fable 5 on the Claude API. An alias is the recommended model ID, and none of these three has a dated full ID listed beside it. Each model is Active, with a context window of 1M tokens and a max output of 128K tokens. This Python SDK loop reads those limits from the Models API:

```python
for alias in ["claude-fable-5-2", "claude-fable-5-1", "claude-fable-5"]:
    m = client.models.retrieve(alias)
    print(m.display_name, m.max_input_tokens, m.max_tokens)
```